**Our services are polyglot. How do I express "null budget" on a Managed Agents session update outside Python?**

Removing a session's spend cap in Claude Managed Agents (beta) means sending `"budget": null` in a session update. Each SDK and the CLI spells that its own way:

| Client | Syntax |
|---|---|
| TypeScript | `budget: null` |
| Ruby | `budget: nil` |
| Go | `Budget: param.NullStruct[anthropic.BetaManagedAgentsBudgetLimitParam]()` |
| Java | `.budget(Optional.empty())` |
| C# | `Budget = null` |
| PHP | `requestOptions: ['extraBodyParams' => ['budget' => null]]` |
| Rust | `.budget(Nullable::Null)` |
| CLI | `--budget null` |

PHP stands out because the null travels in `extraBodyParams` inside `requestOptions`. Whichever client sends it, the work that the budget paused resumes, and the session can't be given another budget later.